A SaaS platform whose MCP tools operate on different customer tenants can send each request to tenant-specific infrastructure if the tenant ID is exposed in a header. A call for `acme-corp` over Streamable HTTP includes these lines:

```http
Mcp-Method: tools/call
Mcp-Name: query_analytics
Mcp-Param-TenantId: acme-corp
```

The last one results from `"x-mcp-header": "TenantId"` on the tool's `tenant_id` string parameter. The example belongs to SEP-2243, a Model Context Protocol proposal created on 2026-02-04 with Final status, whose text does not follow changes made after finalization.